A comic-book publisher attached a ready-made AWS permission set to an intern's account, expecting it to show only job names. The intern turns out to be able to download finished bulk translations and read what the lettering agent discussed. This matches how the managed policies for Claude Platform on AWS work. `AnthropicReadOnlyAccess`, `AnthropicInferenceAccess` and `AnthropicLimitedAccess` each contain a `Get*` wildcard, and two of the IAM actions it matches return content. `GetBatchInference` authorizes downloading batch results as well as reading batch metadata. `GetSession` authorizes reading a session's event stream, which is its conversation history. Switching among those three policies does not remove either ability. A fourth managed policy, `AnthropicSelfHostedEnvironmentAccess`, grants `GetSession` explicitly, so its holders can read session history as well.